# Code review: a version listing script for Claude Platform on AWS

A teammate submitted this command to list the versions of a Managed Agents agent (beta) through Claude Platform on AWS:

```bash
curl "https://aws-external-anthropic.$AWS_REGION.api.aws/v1/agents/versions?agent_id=$AGENT_ID&limit=500" \
    -H 'anthropic-version: 2026-10-21' \
    -H "Authorization: Bearer $ANTHROPIC_API_KEY"
```

**Comment 1: the agent ID is misplaced.** List Agent Versions takes `agent_id` as a path parameter. The string that identifies the agent goes between `agents/` and `/versions`, not in the query string.

**Comment 2: `limit=500` is out of range.** This optional int32 parameter sets the maximum results per page and tops out at 100. Without it, the page size is 20.

**Comment 3: the credentials follow the Claude API pattern.** Anthropic's example for Claude Platform on AWS signs the request with `--aws-sigv4`, supplies the access key pair through `--user`, and sends the session token in `x-amz-security-token`.

**Comment 4: two headers from the AWS example are absent.** The endpoint defines three headers as optional: the string `anthropic-version`, the AnthropicBeta array `anthropic-beta`, and the string `anthropic-workspace-id`. The AWS example sends all three, so the script should match it by adding the beta and workspace headers.

The revised command is:

```bash
curl "https://aws-external-anthropic.$AWS_REGION.api.aws/v1/agents/$AGENT_ID/versions?limit=100" \
    -H 'anthropic-version: 2026-10-21' \
    -H 'anthropic-beta: managed-agents-2026-04-01' \
    --aws-sigv4 "aws:amz:$AWS_REGION:aws-external-anthropic" \
    --user "$AWS_ACCESS_KEY_ID:$AWS_SECRET_ACCESS_KEY" \
    -H "x-amz-security-token: $AWS_SESSION_TOKEN" \
    -H "anthropic-workspace-id: $ANTHROPIC_AWS_WORKSPACE_ID"
```

Note that `$AWS_REGION` appears twice, once in the host name and once in the signing string.